A newsroom's headline-and-graphics tool is due for a move from an earlier Claude generation to current models on the Claude API. The engineer assumes that updating prompts means making them longer. A colleague assumes the opposite and wants to strip them down. Each is half right, because the migration involves both edits.

Text to add comes in two kinds. One is an exact description of the output, such as the length and tone the headlines should have. The other is an explicit request for specific features, for instance animations or interactive elements in a generated graphic.

Text to cut is anti-laziness guidance, meaning lines that urged older models to be more thorough or to use tools more aggressively. Claude 4.6 models are more proactive and might overtrigger on those instructions, so they should be reduced.